**Q: I've had generated slides come back with text running off the edge. Does the Investment Banking plugin's `/one-pager` command check the slide before handing it over?**

It includes a step for that. After the company profile slide is created, the `/one-pager` command in Anthropic's anthropics/financial-services repository moves to a visual review, the fourth of its five steps. Claude is told to convert the slide to an image for review and check it for text overlap or cutoff issues. It must also verify that all data is populated, with no placeholders left. Finally, the command has Claude show you the preview for approval, which happens before the delivery step.